Over the stdio transport of the Model Context Protocol (MCP), every server message shares one output channel and no request has a stream of its own. A client with an active `subscriptions/listen` request therefore has to work out which incoming notifications belong to it. Specification version 2026-07-28 makes the method mandatory: the client MUST correlate them by reading `_meta` and using the field named `io.modelcontextprotocol/subscriptionId`.